The `profile` argument in the Anthropic Terraform provider block pins a configuration to one named profile on the Claude API. Once it is set, the block disregards all other credentials in the environment, including `ANTHROPIC_API_KEY` and `ANTHROPIC_AUTH_TOKEN`, which otherwise win over a profile. This block always uses the profile called `admin`:

```hcl
provider "anthropic" {
  alias           = "admin"
  organization_id = var.organization_id
  profile         = "admin"
}
```